Hard delete, performed through a `DELETE` endpoint of Anthropic's Compliance API, removes content permanently, and the API does not include that content afterward. There is no recovery window, so anything that must be kept has to be retrieved and archived first. Content removed under the organization's retention policy is likewise absent from what the Compliance API returns.